Automatic sign-in to Carlos's code-review connector keeps failing, and he has been copying tokens out of server logs and decoding them by hand to work out what Claude sent.

Claude's auto-connect setup has a built-in test for this. The setup configures Enterprise Managed Auth (Team and Enterprise plans), where Claude presents a signed JWT called an identity assertion and the connector's authorization server returns an access token. Signed in as an Owner or Primary Owner, and with the issuer registered in his test workspace, Carlos clicks **Test connection** under **Connection status**.

The test shows three things:

- which step failed
- what Claude sent and received
- the assertion's decoded claims

If his server rejects a valid assertion with `access_denied` because the user isn't a workspace member or has no seat, administrators see his `error_description` when they run this test.